Every morning, Amara's Python job flags plugins whose content scan reported exposed credentials. Since an upgrade of the Anthropic Python SDK, the job has flagged nothing and raised no error, which makes her suspicious.

The cause is version 2.21.0, released on 2026-12-14 alongside support for plugins outside beta. The plugin field `content_scan.reason` became an enum, a fixed set of values, and those values changed from kebab-case (hyphens) to snake_case (underscores). Code that compares the old strings stops matching, with no error.

```python
# Stops matching, silently
content_scan.reason == "credential-exposure"

# Uses the new value
content_scan.reason == "credential_exposure"
```

Amara should find every comparison against `content_scan.reason` in the job and rewrite each hyphenated value with underscores, since the change applied to the field's values in general.